`TeammateIdle` and `TaskCompleted` are hook events that the Claude Agent SDK for TypeScript added in version 0.2.33, with the corresponding input types `TeammateIdleHookInput` and `TaskCompletedHookInput`. Version 0.2.69 extended hook events with two fields about the agent involved. The `agent_id` field is for subagents, and the `agent_type` field is for subagents and for `--agent`.